**The `Model` property of `MessageCreateParams`**

`Model` is the property of `MessageCreateParams` that selects which Claude model handles a request in the Anthropic SDK for C#. `MessageCreateParams` is the request object passed to `client.Messages.Create` on an `AnthropicClient`. One value that the property accepts is `Model.ClaudeOpus5_6`, set next to `MaxTokens` and `Messages`:

```csharp
MessageCreateParams parameters = new()
{
    MaxTokens = 1024,
    Messages = [new UserMessageParam("Hello, Claude")],
    Model = Model.ClaudeOpus5_6,
};
```